**Sorting valid tool names from invalid ones**

*Here are five names from MCP servers we're wrapping: `billing.refund`, `Get Invoice`, `list-open_tickets2`, `mcp__lookup`, `ant__status`. Which can stay?*

Only `list-open_tickets2` can be declared unchanged as a custom tool in Claude Managed Agents (beta). A custom tool `name` is 1 to 128 characters drawn from letters, digits, underscores and hyphens, and two prefixes are reserved.

| MCP name | Problem | Possible rename |
| --- | --- | --- |
| `billing.refund` | Dot | `billing_refund` |
| `Get Invoice` | Space | `Get_Invoice` |
| `mcp__lookup` | Reserved `mcp__` prefix | `lookup` |
| `ant__status` | Reserved `ant__` prefix | `status_check` |

Check each new name as well: it must be unique within the agent and must not match a built-in tool such as `bash` or `read`.